During review of a pull request for a karaoke playlist suggester, a teammate spots two things: the request names its credential header differently from another service's code, and the secret itself is pasted into the file.

The first is harmless. With API key authentication, Claude in Microsoft Foundry accepts the key in either the `api-key` header or the `x-api-key` header. You can also provide the key to an Anthropic SDK instead of setting a header yourself.

The second must be fixed before merging. Never commit the key to version control or share it publicly, because anyone who has it can make requests to Claude through your Foundry resource. An environment variable keeps it out of the file: the SDK's Foundry client automatically reads `ANTHROPIC_FOUNDRY_API_KEY` when it is defined.